Priya is the only product manager at a small logistics software company. In one week she has to research a market, write a requirements document and prepare an update for her executives, and she wonders whether Claude has an add-on built for her role as a whole instead of for one narrow task.

One option is the Leeward Product Management Toolkit, a plugin listed in the Claude marketplace on claude.com. It provides three kinds of components for product management (PM) work: skills, commands and agents. Its listing describes these as being "for the whole job," which is the breadth Priya is looking for. That description is the listing's own claim. She can read the entry at https://claude.com/marketplace/plugins/leeward-product-management-toolkit and compare it against the work on her calendar.